**`get_forecast` in the Go MCP weather server**

`get_forecast` is a tool in the Go weather server from the Model Context Protocol (MCP) tutorial, and it works in two requests. The first goes to `https://api.weather.gov/points/{latitude},{longitude}`. The tool reads a forecast URL from `properties.forecast` in that response and fetches it as the second request. It then formats up to the next 5 forecast periods with the server's `formatPeriod` helper and joins them with `\n---\n`.

```go
var forecasts []string
for i := range min(5, len(periods)) {
	forecasts = append(forecasts, formatPeriod(periods[i]))
}

result := strings.Join(forecasts, "\n---\n")
```